A clinical operations analyst is writing an internal guide for teammates who want to look up both papers and trials through Claude. He needs an exact inventory of the actions the add-on exposes, spelled correctly.

Elicit, the Claude marketplace plugin for searching and analyzing scientific papers, provides five tools:

- `search_papers`
- `search_trials`
- `create_report`
- `list_reports`
- `get_report`

Two of the names begin with "search", one for papers and one for trials, so both of his team's lookups have a named tool. The other three concern reports. Elicit's listing describes these reports as structured ones that extract and synthesize data across papers, and says that detailed report results can be retrieved. In his guide he copies the identifiers as written, noting that `list_reports` is plural while `create_report` and `get_report` are singular.